A consultant arrives at a client's accounting firm knowing which Claude agent they use and roughly when its setup was created, but nobody can give him the setup's identifier.

The `anthropic_beta_deployment` data source in the Anthropic Terraform provider (`anthropics/anthropic`, public beta) can look up a Claude Managed Agents deployment by filters through `find_one_by`. A deployment is a configured instance of an agent. The block has five optional filters. `agent_id` filters by agent ID. `created_at_gte` returns deployments created at or after a time, and `created_at_lte` returns those created at or before a time; both bounds are inclusive. The remaining two are `include_archived` and `status`. The consultant combines the agent ID with a creation window:

```hcl
data "anthropic_beta_deployment" "client" {
  find_one_by = {
    agent_id       = var.agent_id
    created_at_gte = var.window_start
    created_at_lte = var.window_end
  }
}
```